**Keeping case-study numbers out of a migration estimate**

Figures from other migrations should not be passed off as estimates for the codebase at hand. Anthropic's Claude Code Migration Kit guards against this by limiting how Claude may use the kit's own README while assessing a repository. The six steps get a one-line restatement each at the top of the report. From then on the README serves to label which step is being applied, and it cannot back any claim about the repo. The kit's remaining prompts stay unrun at this stage. The instruction appears in the feasibility prompt, `prompts/00-feasibility.md`.